Three margins, each given as a percentage for both the current and the prior period, sit directly below the profit lines they relate to. Net income (loss) is followed by net margin, operating income (loss) by operating margin, and gross profit by gross margin.

```
NET INCOME (LOSS)             $XX,XXX    $XX,XXX    $X,XXX     X.X%       $XX,XXX   $X,XXX
  Net Margin                  XX.X%      XX.X%
```

The placement comes from the income statement template in `financial-statements`, a skill in the finance plugin of Anthropic's `knowledge-work-plugins` repository.